**I want to attach linked issues when Claude creates a TestDino release, and probably add more later on. What format does that field need, and does it change for updates?**

It needs a JSON array, and the format stays the same for both operations. The field is `linkedIssues`, and the `testdino-releases` skill in the TestDino plugin says it "must be sent as a JSON array for create and update operations." Those operations correspond to the `create_release` and `update_release` tools. The skill words this as a requirement, unlike its softer note on the `type` parameter, where either display or canonical form is accepted and canonical lowercase is only called safest.